**The membership nobody granted**

Tidying up access at a small publishing house, systems administrator Beatriz notices an automated account in the default Anthropic workspace. No colleague remembers adding it, and she would like to remove it.

The explanation may be an implicit membership. Every service account has an implicit default-workspace membership when no explicit membership exists. Such a membership carries the role `workspace_user`, and it cannot be removed.

Beatriz can tell which kind she is looking at through the Anthropic Terraform provider (public beta). Its `anthropic_workspace_service_account` resource, which represents a service account's membership in a workspace, has a read-only Boolean attribute named `implicit`. When `implicit` is true, the membership is this automatic default-workspace one, which accounts for nobody recalling the grant. In that case she should take it off her removal list, because implicit memberships cannot be removed.